**`/model` scope in Claude Code 2.1.144 and 2.1.153**

`/model` changed scope twice in May 2026. Claude Code 2.1.144 (May 19, 2026) made it change the model for the current session only, and pressing `d` in the model picker set a default for new sessions. Version 2.1.153 (May 28, 2026) reversed the arrangement: `/model` saved the selection as the default for new sessions, and the `d` action was replaced by `s`, which switched models for the current session only.